`modelPreferences` is an optional parameter of the Model Context Protocol (MCP) request `sampling/createMessage`, which a server sends to have the client sample an LLM. The field, of type `ModelPreferences`, states which model the server would like. It does not bind the client: the client MAY ignore these preferences and has full discretion over the model it selects. Sampling is deprecated as of protocol version 2026-07-28 (SEP-2577).

```json
"modelPreferences": {
  "hints": [{ "name": "claude-3-sonnet" }],
  "intelligencePriority": 0.8,
  "speedPriority": 0.5
}
```